Subject-matter experts (SMEs) have two review jobs in Step 5 of Anthropic's "How to prepare for AI-driven code modernization projects." While the workflow is being built, they review Claude's work as needed, including any codebase-specific skills or extracted rules, before anything downstream relies on it. While it is being refined on small parts of the codebase, they examine the changes it produces, the agents' process, and the evidence that the certificate, the set of conditions for a correct change, was met.